An overnight job that writes product descriptions for a furniture catalog stalls on one item for much longer than ten minutes, then crashes with an exception the developer has never seen.

Two defaults of the Anthropic Python SDK for the Claude API combine here. A non-streaming request, one that waits for the whole response, is allowed 10 minutes before it times out. Timed-out requests are also retried twice by default, so the job can sit through three attempts on a single item. The exception the SDK raises for a timeout is `APITimeoutError`, a subclass of `APIConnectionError`, whose `__cause__` holds the underlying exception.

The developer can catch `APITimeoutError` around the call, record the item and move on. To shorten the stall, the `timeout` and `max_retries` options lower each default:

```python
from anthropic import Anthropic

client = Anthropic(timeout=20.0, max_retries=0)
```